**Q: I've written plenty of templates, and my MCP prompt's code looks right to me. What would running it through the MCP Inspector really catch?**

It confirms two things before the prompt reaches a real application. The first is variable interpolation: after the required parameters are supplied in the Inspector's Prompts section, the generated text shows whether each value, such as a `doc_id`, landed where it belongs. The second is message structure. An MCP server prompt returns a list of messages for Claude, and the Inspector displays that list, so it is easy to check that the result is what was intended, for example a single message with the role "user".